**Reading the status column when your organization is invoiced**

The **OAuth apps** page in the Claude Console shows one of four statuses for a Linked billing app, the kind of Claude Platform app that customers link their organizations to so that its requests can be billed to them. Linked billing is part of the Claude Platform OAuth beta, and its behavior can change. The path through the statuses is shorter under invoiced billing, where Anthropic invoices the app owner's organization for API usage and the organization buys no prepaid credits.

| Status | Meaning | For an invoiced organization's app |
| --- | --- | --- |
| **Testing** | The app isn't published | The starting point, with the normal test user and spend cap rules |
| **In review** | Anthropic is reviewing the app or a change | Neither publishing nor editing leads here |
| **Not approved** | Anthropic reviewed and didn't approve | No review takes place to produce this result |
| **Active** | The app is live | Reached at the moment of publishing |

The move from the first row to the last takes two clicks, provided that client authentication is already set up: **Publish app**, followed by **Publish app** in the dialog box. No waiting period separates the second click from the live app.

Edits to the live app follow the same pattern. On the standard route, a change sent to review returns **Who can link** to **Test users only** until Anthropic approves it. An invoiced organization's changes are never sent to review. They are stored when someone clicks **Save changes**, or when someone uploads or removes a logo, and no domain check or confirmation comes afterward. A new redirect URI, for instance, is saved without a request to prove its domain.